**Who signs off on our monthly recurring journal entries if we follow Anthropic's finance plugin?**

The accounting manager. The journal-entry-prep skill, part of the Finance & Accounting plugin in Anthropic's knowledge-work-plugins GitHub repository, includes a typical approval matrix, a table that pairs each entry type and amount with an approver. Standard recurring entries go to the accounting manager at any amount, so that row has no dollar threshold. Treat the matrix as typical and not as a fixed rule: the skill notes that "Thresholds should be set based on your organization's materiality and risk tolerance." It also states that it does not provide financial advice and that qualified financial professionals should review all entries before posting.